A solo founder has more coding tasks than waking hours and asks how long an AI agent can really be left alone before it needs a person again.

Silas Alberti, SVP of Research at Cognition, calls that span the horizon: how long a model can be self-sufficient. He said it was the biggest thing his team, which trains and tests the models behind the AI software engineer Devin, noticed with Claude Fable 5. On some tasks he told it before bed, "Okay, just please keep working on this and don't stop until I wake up." He woke to find it had been working for eight hours straight and making real progress, which he had not seen before.

Alberti placed the jump in a small class of true step changes, the kind that come roughly once a year.